**Claude Tag rejects "hidden characters" in Bundle instructions. Do I have to strip newlines and tabs? And can sending back the existing text unchanged trip that check?**

No on both counts. Tabs, line feeds, and carriage returns are not treated as hidden, so multi-line, indented instructions are fine. The hidden-character rule targets things such as control characters, directional formatting characters, and runs of invisible characters, which make Update Bundle return `400`. When the text you send is identical to the stored instructions, the API skips the hidden-character check and also the check that non-empty text has a visible character. Once the text differs from what is stored, both checks apply. This describes the Claude Tag API beta for Claude Enterprise organizations.